The payroll-prep skill in Anthropic's small-business plugin has Claude run a reconciliation check after posting payroll to the ledger. The check verifies four things:

1. Total debits equal total credits.
2. Net pay in the entry matches the actual bank debit from the payroll provider.
3. Job-allocated hours sum to total paid hours, minus whatever went unallocated.
4. The period the entry lands in matches the pay date, not the period end.